**Q: My dashboard shows the key as healthy, so how can Claude be returning `cmek_key_network_blocked`?**

Both can be true. `cmek_key_network_blocked` is a 400 error for customer-managed encryption keys (CMEK), and the key itself might be healthy when it appears. The error says that the request to your key management service was blocked by that service's network access controls, such as a KMS firewall or an IP allowlist.

To fix it, allow Anthropic's published IP addresses in your key management service's network rules. If you review the rules and your configuration looks correct, contact Anthropic support.